**Worked example: from a manual run to a Sunday schedule in Claude Cowork**

A manager prepares for the week of April 27, 2026. She creates the folder Planning / Week-of-2026-04-27 and sets it as her working folder in Claude Cowork. It holds `week-ahead.md`, `staff-meeting-agenda.docx` and `open-items-carryover.md`. Her own prep notes join those files as the week goes on, so her Friday retro can read from that one folder.

The briefing surfaces prep work to be done. She uses `/task-management`, a skill from the Productivity plugin, to track those prep tasks and their owners.

Having given Claude feedback during the task, she wants to keep it. The plugin's `/start` skill, which writes a brief per meeting from next week's calendar, is meant to be adapted, and a task's work can also be saved as a skill of her own. She sends:

```
Make what we've done in this task so far into a skill, or edit the /start skill with my feedback.
```

After a few minutes of conversation, the skill runs with her standards. To make it recurring, she could open Scheduled in the sidebar, but she asks Claude directly:

```
Set up a scheduled task: run /start every Sunday at 5:00pm, create a Week-of-<next-monday> folder under Planning, and write the week-ahead doc and per-meeting agendas there.
```

The resulting task, "Week-ahead chief of staff," runs `/start` against Calendar, Slack, Gmail and Drive each Sunday afternoon and writes to a new Week-of folder.